**The advisor tool's closing review on difficult tasks**

With the advisor tool (`advisor_20260301`, beta on the Claude API), difficult coding and agent tasks benefit from a final call placed after file writes and test outputs have entered the transcript. Anthropic's suggested timing block attaches a precondition: the executor model first makes its deliverable durable, meaning it writes the file, saves the result or commits the change. The advisor model's call takes time, and if the session ends during it, a durable result persists while an unwritten one does not.